A developer reviewing a Claude app eval may want to sort cases by any metric's score, see side-channel columns, click into a transcript with its tool calls and attachments rendered, and follow diffs and trend charts from round to round. Only one of the Claude API skill's two report builders offers all of that, and it is usually absent, since the skill extracts neither it nor its `lib/`. Its name is `build-report.mjs`.